If a chart's colors look unprofessional, there are two suggested routes: adopt an established palette like Tableau10, or define custom corporate colors. If axis labels run into one another, either shrink the font or turn the labels with a setting such as the one shown below. These are issues 3 and 4 in the list of common chart generation problems in Task 4 of Anthropic's initiating-coverage skill, kept in the `anthropics/financial-services` repository.

```python
rotation=45
```